**Can I run Claude Managed Agents through my AWS account, or is it only on the first-party Claude API?**

You can run it through AWS. Claude Managed Agents is available on Claude Platform on AWS, the offering that Anthropic operates while AWS supplies authentication, IAM-based access control, and AWS Marketplace billing. The supported pieces include agents, environments, sessions, scheduled deployments, credential vaults, memory stores, webhooks, multiagent orchestration, and self-hosted sandboxes.

Three behaviors differ from first-party Claude Managed Agents. Autonomous sessions need reauthentication after 6 hours without user events, sessions on self-hosted environments can't attach memory stores, and self-hosted workers authenticate with AWS IAM (SigV4) or an AWS Console API key in place of an environment key.